Output from a tool shows up under the `user` role, not the assistant role, when the Claude Compliance API returns a local session transcript (a Claude Enterprise session from a user's machine):

```json
{
  "type": "tool_result",
  "tool_use_id": "toolu_01AbCdEfGhIjKlMnOpQrSt",
  "name": "Read",
  "is_error": false,
  "content": [
    { "type": "text", "text": "def test_login_expiry():\n    ..." }
  ],
  "truncated": false
}
```

The call behind it lives in an assistant message with `id`, `name`, `truncated` and an `input` that must be decoded from a JSON string. That block's type is `tool_use`.